# Console labels you meet when connecting a customer's EFS bucket

This reference lists the Claude Console controls involved when an Organization Admin on Claude Platform connects an Enterprise Frontier Safeguards (EFS) bucket that a customer holds. Read what the customer can see before you start, and during the beta talk to your Anthropic account team before the attach.

| Label | What you do |
|---|---|
| **Organization** | Select it at the top of the Data retention page (https://platform.claude.com/data-controls/retention). |
| **Connect storage** | Follow it under **Storage destinations** to open the dialog box. |
| **Use this storage destination exclusively for one of your customers** | Select it together with the customer's user profile. The profile can't be added later, and without it other customers' data can end up in the bucket. |
| **Create in AWS** or **Create in Google Cloud** | Give the customer what this step shows. |
| **Finish setup** | Click it beside the bucket if you closed the dialog box. |
| **Test setup** | Click it once the customer confirms that they ran the setup, after a 10-minute wait for Google Cloud Storage. |

Two situations change the path.

If the exclusivity checkbox is absent, cancel the dialog box. Register the bucket through the Admin API with `POST /v1/organizations/external_storage`, and set `user_profile_id` to the customer's user profile ID. You still return to the Console afterward, because it supplies what the customer runs: the setup file and its commands for Amazon S3, or the Terraform file and commands for Google Cloud Storage.

If the bucket can't be selected for a workspace, look at the test. Selection opens only after **Test setup** passes.